**Tracing a management quote back to its earnings call**

When an earnings preview relies on something management said, whether a direct quote, commentary or guidance, the appendix row backs it with the exact sentence from the call, the speaker, the full transcript name and the `key_dev_id` value passed when the transcript was retrieved. A sample row with a placeholder-style ID reads:

```
"We expect comp sales growth of 3-4% in Q4" — CEO John Furner. Source: Q3 FY2026 Earnings Call Transcript (key_dev_id: 12345678)
```

Both the rule and this illustrative row belong to earnings-preview-single, a skill in the partner-built S&P Global plugin of anthropics/financial-services.